# Recipe: print a subagent's answer, then release its slot

**Goal.** Follow a running subagent in a Claude Managed Agents (beta) session until it stops, show its text, and archive its session thread. A session holds at most 25 child threads at a time, and idle ones count until archived. The primary thread, advisor threads and workflow run threads are outside that limit.

**Step 1: stream until idle.** This Python assumes `client`, `session` and a running `thread`.

```python
with client.beta.sessions.threads.events.stream(
    thread.id,
    session_id=session.id,
) as stream:
    for event in stream:
        match event.type:
            case "agent.message":
                for block in event.content:
                    if block.type == "text":
                        print(block.text, end="")
            case "session.thread_status_idle":
                break
```

The stream replays nothing, so it shows only events from the moment of connection.

**Step 2: decide.** Idle means that the agent awaits input. Archiving terminates the thread, and a thread that has emitted `session.thread_status_terminated` accepts no further input. An unrecoverable error has the same effect, as does the end of a consultation for an advisor thread. Archiving is optional and meant for threads whose work is complete.

**Step 3: archive.**

```python
archived = client.beta.sessions.threads.archive(thread.id, session_id=session.id)
print(archived.status, archived.archived_at)
```

The call succeeds on an `idle` thread only. A thread waiting on `requires_action` qualifies as idle.

**Variation: stop early.** To archive a thread that is still running, send an interrupt before step 3:

```python
client.beta.sessions.events.send(
    session.id,
    events=[{"type": "user.interrupt", "session_thread_id": thread.id}],
)
```

An interrupted child skips the report that it normally sends the primary thread's agent at the end of a turn.

**Not for workflow runs.** The server archives a run's threads, and clients cannot do so while the run is open.